"Install as app," the Claude feature that turns artifacts into Mac and Windows apps, reflects a shift that Anthropic described on November 24, 2026. Artifacts started out as work outputs to share, like a chart or a webpage. Anthropic says people now use them as everyday tools, for example a meeting prep page that regularly pulls from calendar and email, or a tracker for orders that need to ship that day. Its view is that a tool relied on for work should open like other apps and remind the user when something needs attention.